**The EventBridge rule generator example**

The EventBridge rule generator is an example web app in the Claude Academy course "Claude with Google Cloud's Vertex AI". A user types a description such as "Rule to monitor EC2 instances", clicks generate, and expects clean JSON for an AWS EventBridge rule that can be copied and used immediately. The example shows why raw output matters: if Claude returns the JSON in a markdown code block with explanatory headers and footers, "copy all" no longer works and the user has to select the JSON portion by hand.